**ActiveCampaign connector for Claude**

ActiveCampaign is a connector listed in the Claude marketplace at claude.com/marketplace/plugins/activecampaign-connector. It is added to Claude through the page's "Add to Claude" button. The listing summarizes the connector's purpose in one line: "Create and send campaigns, build automations, automate reporting, and analyze performance." Those four jobs are carried out against the user's own ActiveCampaign account once it is connected.